AWS IAM with Signature Version 4 (SigV4) request signing and API key authentication are the two methods that Claude Platform on AWS accepts. Claude Platform on AWS is the Anthropic-operated service that gives access to Claude through an AWS account. SigV4 holds the primary role, and the API key is the alternative. The two methods differ in the credential that accompanies a request. The base URL is identical for both, and so is the request format.